Before a quarterly meeting, the general counsel of a cosmetics company asks an IP specialist which registrations need attention soon and which are most pressing. The specialist can answer with the portfolio skill of the IP Counsel Plugin (`ip-legal`) from Anthropic's claude-for-legal repository.

That skill keeps a registration register, renewal deadlines and a status dashboard. To see what is coming due, the specialist runs:

```
/ip-legal:portfolio
```

The output lists registrations that have renewal, affidavit or maintenance deadlines in the next 90 days, grouped by urgency. The window covers roughly the quarter the general counsel asked about, and the grouping shows which items come first. Registrations whose deadlines fall later than 90 days are not part of that output.